Mechanics at a garage read repair guidance as Claude streams it to a C# desktop app. When a reply breaks off with an error from the API, neither `AnthropicRateLimitException` nor `Anthropic5xxException` catches it.

An error event in a Claude API stream never matches an SDK's status-specific class or an error code's class. Those go by HTTP status and error code, and the event's HTTP status is the stream's 200 or is missing.

In C#, catch `AnthropicSseException` from `Anthropic.Exceptions` and check its `Type` to tell events apart. Python and Ruby use `APIStatusError`, TypeScript uses `APIError`, Java uses `SseException`, PHP uses `APIStatusException`, Rust matches `StreamError::Event(error)`, and Go calls `errors.As(stream.Err(), &apierr)`. The type is read as `type` in Python, TypeScript, and Ruby, `Type()` in Go, `type()` in Java, `getType()` in PHP, and `error_type()` in Rust.